**Resuming a thread the next morning**

*Support bot here, built on the Claude Messages API with message threads. Customers often reply a day later. Will the thread still be around?*

It won't. Message threads, a beta feature that lets the API keep a conversation so that later requests send only new messages, are deleted by the API no more than 1 hour after their last use. Your design should assume an even shorter life: plan for expiry 5 minutes after the last response that the API stored. The hour is an upper limit on how long a thread can exist and gives no assurance that it lasts that long. Threads are best-effort, so keep each customer's whole conversation in your own application.